Single sign-on (SSO) on GitHub can hide an organization from the GitHub table on Claude's **Organization settings > Git providers** page, where GitHub is linked for Claude Tag. A note under the table counts how many organizations are hidden this way. Authorizing the Claude app for those organizations on GitHub makes them appear in the table.